**The two secret-rotation methods in the Ruby SDK (Claude Managed Agents, beta)**

`client.beta.vaults.credentials.update` and `client.beta.sessions.resources.update` each overwrite a secret that a Claude Managed Agents setup already holds. The first acts on a credential inside a vault, the store for MCP server credentials, and replaces its tokens. The second acts on a GitHub repository mounted on a session and replaces its `authorization_token`.

```ruby
client.beta.vaults.credentials.update(
  credential.id,
  vault_id: vault.id,
  auth: {
    type: "mcp_oauth",
    access_token: "xoxp-new-...",
    expires_at: "2026-05-15T00:00:00Z",
    refresh: {refresh_token: "xoxe-1-new-..."}
  }
)

client.beta.sessions.resources.update(
  repo_resource_id,
  session_id: session.id,
  authorization_token: "ghp_your_new_github_token"
)
```